**Q: How do I know the Ping email fix for Claude actually worked? One person still can't get in even though SCIM shows the new address.**

For a Claude Enterprise plan or Console organization using SCIM provisioning with PingOne or PingFederate, verify in three ways. Sample some provisioned people and confirm that the email in the provisioning log matches the format SSO sends. Have an affected person clear browser cookies for claude.ai and then log in via SSO. Confirm that people aren't creating free accounts. For your remaining person, whose email is updated in SCIM, check for a rogue free org or a ghost account (a seat provisioned under the wrong email), then clear cookies and retry. Claude's Support team handles removal of either.